`repos_truncated` is a boolean in a `github_access` entry of the Compliance API activity `ccr_agent_proxy_profile_created`, which records the creation of a Claude Code agent proxy profile. It indicates that `repos` was capped and omits some of the granted repositories. Both `repos` (owner/name strings) and `repo_ids` (numeric GitHub IDs) include at most 100 entries. For the full figure, `repo_count` gives the total number of repositories the profile can read and write to, including any that were omitted.